Signing in a third time hasn't helped: a Python script that drafts lesson plans for a driving school still returns 401 on the developer's Linux desktop, although commands in the same terminal reach Claude without trouble.

The SDK and Anthropic's `ant` CLI may be reading different folders. On Linux and macOS with `XDG_CONFIG_HOME` set, `ant auth login` saves under `$XDG_CONFIG_HOME/anthropic`, but the Python, Java, Ruby and PHP SDKs read `~/.config/anthropic/`. On Windows, the PHP SDK before 1.11.0 also reads a different folder from `ant`. The SDK then finds no login or an older one, and a miss shows up as a 401 or a credential error.

The fix is to set `ANTHROPIC_CONFIG_DIR` to the folder that `ant` reports:

```sh
ant auth status   # read the "Config dir" value
export ANTHROPIC_CONFIG_DIR="<Config dir value>"
```